**Decision guide: will my setting still apply in Claude Code 2.1.332?**

Three changes in Claude Code 2.1.332 affect whether a saved or configured value is ignored, carried over or cut short. Find the case that fits.

**You use Claude Desktop's Code tab on Anthropic's API, and your own settings hold a gateway address.**
- If a default, side-request, alias or subagent model id beside that address does not start with `claude`, the Code tab ignores it.
- If `CLAUDE_CODE_AUTO_COMPACT_WINDOW` beside that address is under 200K, the Code tab ignores it too. Use `/autocompact` instead.
- Both rules are stated only for the Code tab on Anthropic's API and only for values in your own settings.

**You switch models from the Claude mobile app or claude.ai.**
- An effort level can be saved for each model. If the new model has none saved, the switch keeps the level you saved for the previous model.
- The carry-over depends on that condition. It is described only for a new model with no saved level, and only for switches from those two places.

**You rely on `awsCredentialExport`.**
- If the export completes within 10 minutes, the new limit does not come into play.
- If it stalls or runs longer, it times out at 10 minutes. Earlier versions waited forever.